Extended thinking, the `budget_tokens` mode of the Messages API, is available on Claude Mythos Preview, Claude Opus 4.5 and Claude Haiku 4.5, and marked deprecated on Claude Opus 4.6 and Claude Sonnet 4.6. The Claude API carries all five. Amazon Bedrock and Microsoft Foundry (hosted on Azure) list only Claude Haiku 4.5. Amazon Bedrock (bedrock-runtime), Claude Platform on AWS, Claude Models on Google Cloud (Anthropic managed or Google managed) and Microsoft Foundry (hosted on Anthropic) list every model except Claude Mythos Preview.